`MeetingParticipantsCtrlEventListener` is the participants listener in the Meeting SDK Linux reference of the partner-built Zoom plugin (anthropics/knowledge-work-plugins). It implements `IMeetingParticipantsCtrlEvent` from `meeting_service_components/meeting_participants_ctrl_interface.h`. A host change calls the host callback, while a co-host change calls the co-host callback only if `isCoHost` is true. Join, leave and hand events get empty bodies.

```cpp
void onUserJoin(IList<unsigned int>* lstUserID, const zchar_t* strUserList) override {}
void onUserLeft(IList<unsigned int>* lstUserID, const zchar_t* strUserList) override {}
void onHostChangeNotification(unsigned int userId) override {
    if (onIsHost) onIsHost();
}
void onCoHostChangeNotification(unsigned int userId, bool isCoHost) override {
    if (isCoHost && onIsCoHost) onIsCoHost();
}
void onLowOrRaiseHandStatusChanged(bool bLow, unsigned int userid) override {}
```